To group Claude models into families on a settings page, Marco wrote a regular expression that looks for words like "opus" inside each model ID. The Claude API's beta Models API advises against inferring the family from the `id` and offers a field for the job instead.

In the `GET /v1/models` response, each model has a `line` field naming its model line: `haiku`, `sonnet`, `opus`, `fable` or `mythos`. Claude Opus 4.5 and Claude Opus 4.6, for instance, both report `opus`. Marco replaces his pattern with a lookup on `line` and covers two extra cases. The value is `null` when a model belongs to no line, and further lines may be added, so his page needs a place for models with no line and for line names it has not seen before.